Fencing, provenance, guardrails, memory validation and approval are the gates around the merchant agent in Anthropic's `commerce-agents` repository. Their code sits in two packages, `merchant_agent` and `commerce_common`, and the list of them is kept in `docs/safety.md`. Approval matters because a merchant write is only staged until a person signs off on it. The mark that records the approval is made by the host application's code, which writes to `state.approved_change_ids` on the session's `MerchantSessionState`.